Describing an agent and describing the sandbox it works in are kept apart in Claude Managed Agents, Anthropic's hosted agent product. A developer choosing a model or editing a system prompt is working on one configuration, while a developer defining the sandbox is working on another. Both have to be supplied to use the product. The one holding tools, skills, model and system prompt is the agent config, and the one holding the sandbox definition is the environment config.